One model with extended thinking support appears for the Claude API alone and for none of the cloud platforms. Extended thinking here means a Messages API request with `thinking.type: "enabled"` and a `budget_tokens` value. The model lists for Microsoft Foundry, Google Cloud, Claude Platform on AWS and both Amazon Bedrock offerings omit this model, which is Claude Mythos Preview.